**What does Claude Code's retry event give me for a "retry 2 of N, next try in X seconds" display?**

The `system/api_retry` event, which `claude -p` emits in `stream-json` output before retrying a failed API request, has the numbers you need as integers. `attempt` is the current attempt number, starting at 1. `max_retries` is the total retries permitted for this failure's cause. `retry_delay_ms` is the number of milliseconds until the next attempt.

For diagnostics, `error_status` holds the HTTP status code of the failed attempt. It is `null` when the attempt got no HTTP response from the API, so your code must handle a non-integer value. The event also has `uuid`, a unique event identifier, and `session_id`, the session that the event belongs to.